**`@anthropic-ai/sdk` and the anthropic-sdk-typescript repository**

`@anthropic-ai/sdk` is the official TypeScript SDK for the Claude API, and its code lives in the GitHub repository anthropics/anthropic-sdk-typescript. The repository has a base of generated code, with hand-written helpers, streams, tool runners, credentials and middleware on top of it. The platform clients are kept in `packages/{aws,bedrock,foundry,google-cloud,vertex}-sdk`, and each is released as a separate package.

```sh
npm install @anthropic-ai/sdk
```